Salesforce in Claude is a Claude plugin for sales work. A claude.com changelog entry announced that the plugin is now generally available, and it named two account types that can use it: Team plans and Enterprise plans. The entry files the plugin under the product Claude, the feature Plugins, and the department Sales.